A freelance developer maintains codebases for five clients and wants her Claude agent to remember lessons between sessions. She has sketched an elaborate folder tree that all five projects would share.

The Claude memory tool (`memory_20250818`) on the Claude API fits the goal: Claude writes what it learns to files under `/memories`, and her application stores them. Her layout should change in two ways, though. The Claude Cookbook memory tutorial (for Claude Sonnet 4.6, dated May 22, 2025, with memory in beta) advised starting with a single memory file for patterns, such as `/memories/patterns.md`. It also advised per-project memory isolation to prevent cross-contamination, where notes from one project turn up in another.

Because the tool is client-side, she controls the storage and can give each project separate memory. Claude creates the first file with a call like this:

```json
{"command": "create", "path": "/memories/patterns.md", "file_text": "..."}
```